**Q: When Claude finds lots of unused but reachable code in the Claude Security attack surface stage, what goes to the top of the list?**

Pre-auth 0-click parsing code comes first. That means parsing code that can be reached before authentication and without any action by a victim. The Default Attack Surface Reduction stage, stage 1 of the attack-surface-analysis skill in Anthropic's Claude Security plugin for Claude Code, tells Claude to prioritize candidates by code complexity times exposure. Candidates are pieces of code reachable in the default configuration but unused by any default functionality. Under that rule, code that is both complex and highly exposed ranks ahead of code that is simple or harder to reach.